A crossword app's callback route crashes with a missing-key error whenever a solver backs out of the Claude approval page. The developer plans to catch the crash and show "You cancelled."

With Sign in with Claude (a Beta Service whose behavior can change), a declined request comes back with an error in place of the `code`, while `iss` and `state` are still present:

```text
https://app.example.com/claude/callback?error=access_denied&error_description=the+user+declined+the+request&iss=https%3A%2F%2Fidentity.anthropic.com%2Fusers&state=RANDOM_STATE
```

The route should check `state` and `iss` first, then look for `error` before reading any code. If `error` is present, it stops. The planned message claims too much, because `access_denied` also arrives when the user can't approve the request. A line such as "Your sign-in didn't complete" is accurate in both cases.